**Q: I'm new to load testing. If I set concurrency to 50 in the MCP Inspector, am I simulating 50 separate clients?**

**A:** Not by default. All calls in a load run share one connection, so you are measuring concurrent requests on a single session. For separate sessions, add `--load-connections <n>`, which opens `n` independent connections with the same transport, headers and OAuth. That reveals per-session state, session setup cost, connection limits and contention that appear only across sessions.

The flag works over HTTP and SSE only. Over stdio, each connection would spawn its own server process, so you would test `n` isolated servers instead of one server under `n` sessions. Asking for more than one connection over stdio exits `1` with `load_flag_conflict`.